**What do I get back when Claude reviews a contract? A list of notes in the chat?**

You can get the marked-up document itself. Claude can create a redlined contract, which is a version of the agreement with its proposed edits recorded as tracked changes. A margin comment explains each edit, so the file shows both what to change and why the change matters, much as a legal team's markup would. In one example review of a vendor agreement for a Series B startup, Claude made 19 edits, including capping previously unlimited liability at 12 months of fees and adding 30-day termination for convenience with a pro-rated refund.